**Tracking shared sessions and plugin installation preferences**

Accessing a session share is an event of its own in the Claude Compliance API activity feed, logged as `session_share_accessed`. The creation of the share is logged as `session_share_created` and its revocation as `session_share_revoked`. When an org admin changes how a plugin's installation preference is set, the feed names the event `plugin_installation_preference_updated`. The endpoint `GET /v1/compliance/activities` returns these entries and can be limited to them by type.

```
GET /v1/compliance/activities?activity_types[]=plugin_installation_preference_updated
```